A data analyst likes having Claude follow his reusable task procedures in the browser, but most of his day is spent in a terminal or in Microsoft 365. He has been switching windows to claude.ai whenever he wants one of those procedures.

The procedures are skills, directories of instructions, scripts, and resources that Claude loads for specific tasks. Skills aren't confined to claude.ai and the Claude desktop app, which are the places where you find them, turn them on, and use them in conversation.

For terminal work, Claude Code is the product to use: skills can be created, installed, and invoked from the Claude Code CLI. For office work, he can use his skills while working in the Microsoft 365 add-ins. Skills carry risks of prompt injection and data exfiltration, so he should install only those from trusted sources.